**I want a chat alert reading "bucket X failed because Y, affecting workspace Z." Can I fill that template from Anthropic's storage event?**

Only X is available. This is an `external_storage.failed` event from organization webhooks (beta, Claude API), sent when a customer-owned storage bucket fails Anthropic's daily check:

```json
{
  "type": "event",
  "id": "whe_2b7e9d4c1a6f8035e2d9b6c3a0f51e84",
  "created_at": "2026-12-02T06:41:19.305127Z",
  "data": {
    "type": "external_storage.failed",
    "id": "estrg_01SDCCSbTxrXDpWc1phhtcfK",
    "organization_id": "org_011CZkZBj9RsYd3wNcHvKq6t"
  }
}
```

The bucket is `data.id`, which starts with `estrg_`. Nothing in the event explains why the bucket failed or says which workspaces use it. If your alert shows a time, label it carefully: `created_at` records Anthropic's first attempt to send the event, not when the check ran, and it can include fractional seconds.